Priya is building a research assistant on the Claude API and wants to know how much slower it will feel if she pastes in far more background material. She has been guessing.

A Claude Cookbook latency test published on November 2, 2026 gives her a reference point. It timed one-token replies to new, uncached prompts and kept the fastest of three runs. From 17,066 to 199,994 prompt tokens, Opus 5.5 went from 0.52s to 0.96s, Sonnet 5.5 from 0.44s to 0.94s, and Haiku 5.5 from 0.50s to 1.02s. At 100,002 tokens the times were 0.74s, 0.74s and 0.76s.

Each model gained about half a second, or roughly a quarter of a second per 100,000 input tokens. Latency changes with service conditions, so Priya's own timings may differ from run to run.